**A client that flushes queued events all at once**

Consider a client that queues events while offline and then sends 75 of them in one request to self-hosted Claude Managed Agents. On 0.20.0 the server answers with a `400` error. Sending 50 events and then the remaining 25 avoids the failure, as does any other split into small enough batches. The cause is the limit of 50 events per request that arrived with version 0.20.0.